**Fast mode: checks before adoption**

Fast mode on the Claude API, controlled by the request's `speed` field, gives faster output from the same model at a higher price. Before adopting it, confirm three things in the current documentation: what it speeds up, what its price multiplier applies to, and what it cannot be combined with. Then measure its effect on the application's own workload.